The `max_tokens` cap in a Claude API advisor tool definition (beta) has two visible effects once an advisor call reaches it. The result block for that call carries `stop_reason: "max_tokens"`. The executor, meaning the request's top-level model that asked for guidance, sees the advice with a truncation note appended. The cap covers the advisor model's thinking plus text for a single call.

```json
{
  "type": "advisor_20260301",
  "name": "advisor",
  "model": "claude-opus-5-5",
  "max_tokens": 1024
}
```